An enterprise seller covers three hundred accounts and worries that a weekly check means three hundred separate lookups.

Step 1 of the Common Room plugin's watchlist skill is organized by kind of change instead of by account. Claude first checks commonroom_get_catalog for the fields the workspace has and is told never to guess them. It then runs one commonroom_list_objects query per kind of change, such as visits to high-intent pages, new contacts engaging, or hiring.

Each query is scoped to the time window and to the whole watchlist: its segment with `groupSegmentId` or `memberSegmentId`, or its domains with `companyWebsite`. The job-change query is the exception, since it runs on the champion set over the last 90 days. Apart from detail lookups for the top accounts, the skill tells Claude never to fall back to one query per account.